# Worked Example: Syncing a Claude Design System from GitHub

Priya's product team defines its colors, type and components in a GitHub repository. She is on a Team plan, one of the plans where Claude's design systems are in beta, and she wants Claude's designs to match the product.

**First sync.** On the empty design system page she picks **Sync from GitHub**. Claude asks which repository to read and what she wants brought in. She names the repository and also the folder with the interface code, which gives Claude less to read than the entire repo. Claude imports colors, type styles, spacing, corner radii, fonts, logos and docs. The process is designed to leave her repository unchanged.

**Components.** These are optional. Claude lists the components it found and asks Priya which ones to include. Bringing them in requires running the project's build, so Claude asks her before doing that. She agrees and picks the button and card components.

**Verification.** Priya asks for a settings screen and selects a button in the resulting design. The outline is a different color and the Layers list names the component, which tells her which one Claude used.

**Second sync.** Weeks later, engineers change one color, add a spacing value and delete an old token (a named design value). Priya syncs again. The color updates and the spacing value is added. Her usage notes, overview text, fonts and assets remain. Claude lists the token that the code no longer defines and asks her before removing it.